A sports statistics site produces match recaps in bulk with Claude. The developer can loop over the returned items in Java, but wants the recap wording itself for the page, and the reason for any failure for the log.

Both values sit a few calls deep in the Java SDK for the Message Batches API, which processes Messages API requests asynchronously. A succeeded result holds a message whose content is a set of blocks, and `block.text()` picks out the text ones. An errored result gives its detail through `failed.error().error()`.

```java
String id = response.customId();
response.result().succeeded().ifPresent(ok ->
    ok.message().content().forEach(block ->
        block.text().ifPresent(text -> System.out.println(id + ": " + text.text()))));
response.result().errored().ifPresent(failed ->
    System.out.println(id + ": " + failed.error().error()));
```

In this code `response` is a `MessageBatchIndividualResponse`, and `text.text()` is the recap.